A museum is opening a new conservation department, and its IT administrator, Tendai, wants a script that sets up a fresh set of users for it in the museum's Claude organization. First he needs to see which sets already exist, so that he doesn't make a duplicate.

The Anthropic Python SDK covers both steps with its beta methods for RBAC (role-based access control) groups. `client.beta.organization.rbac_groups.list(**params)` sends GET /v1/organizations/rbac_groups and returns `SyncPageCursor[BetaRBACGroup]`. `client.beta.organization.rbac_groups.create(**params)` sends POST to the same path and returns the new group as a `BetaRBACGroup`. Neither method takes a group ID as a positional argument. In the code, `client` is the SDK client and the two dictionaries hold each call's keyword parameters.

```python
existing = client.beta.organization.rbac_groups.list(**list_params)
group = client.beta.organization.rbac_groups.create(**create_params)
```